**Troubleshooting: the Go SDK repository has no version 2 upgrade steps**

*Applies to:* Anthropic's Go SDK, maintained in the GitHub repository `anthropics/anthropic-sdk-go`.

*Symptom:* You want to move a Go project to version 2 of the SDK. You open the migration document in the repository, expecting a list of steps, and find a heading and a single sentence.

*Cause:* Nothing is missing from your checkout. The migration document in `anthropics/anthropic-sdk-go` is only a pointer. Its one sentence tells readers who are upgrading to version 2 to follow the migration guide in the Claude API docs, and it carries no instructions of its own.

*Fix:*

1. Go to the Claude API docs, which is where the migration guide is published.
2. Open the migration guide for version 2 of the Go SDK.
3. Follow that guide to carry out the upgrade in your project.

*What will not help:* Rereading the repository's migration document or scrolling for a hidden section turns up nothing more, because the document ends after the sentence that refers to the guide. If a teammate asks where the upgrade to version 2 of `anthropic-sdk-go` is described, send them to the Claude API docs directly.